**Keeping v1.0 tokens by making the audience the client ID**

A developer registering a Claude connector's MCP server URL in Microsoft Entra may want the API registration to continue issuing v1.0 access tokens. One approach makes the audience of all its access tokens the API app's Application (client) ID. Because every token is affected, all services that validate them need to be checked for acceptance of that ID in advance, and the change has to be in place before the URL is added. It is made by adding the `aud` optional claim with the `use_guid` property.